**Ending an agent run with a tool call**

An agent loop needs a signal that the work is finished and a label for the outcome. The auto-claims example in the Claude Cookbook's Cost Optimization guide gets both from one tool call. Claude is instructed to finish each adjudication with exactly one verdict tool. A call to `approve_claim` yields APPROVE, `deny_claim` yields DENY, `route_to_supervisor` yields SUPERVISOR and `refer_to_siu` yields FRAUD. These four are the terminal tools, and the name-to-label mapping that the Python loop watches is the `TERMINAL` dict. The instruction in the system prompt reads:

```
Conclude every adjudication by calling exactly one of `approve_claim`, `deny_claim`, `route_to_supervisor`, or `refer_to_siu`.
```